While writing validation tests for a podcast-editing tool, a QA engineer realizes that her checker accepts only text inside model messages. She needs the full list of block kinds that could legitimately show up, including sound clips.

The Model Context Protocol (MCP) schema, version 2026-07-28, gives that list as `SamplingMessageContentBlock`, the type allowed in the `content` of a `SamplingMessage`. It is a union of exactly five types:

```
SamplingMessageContentBlock:
  | TextContent
  | ImageContent
  | AudioContent
  | ToolUseContent
  | ToolResultContent
```

Her tests should therefore cover text, images and audio, plus the two tool blocks. `ToolUseContent` is the assistant's request to call a tool, and `ToolResultContent` is the result passed back to the assistant. The union is deprecated as of protocol version 2026-07-28 (SEP-2577), and it remains in the specification for at least twelve months.